`fine-grained-tool-streaming-2025-05-14` is a Claude API beta header that affects only tools with no `eager_input_streaming` value: those tools get fine-grained tool streaming, where input is sent without server-side buffering or validation. The per-tool `eager_input_streaming` field is its replacement. A tool that sets the field explicitly to `false` stays on buffered streaming even in a request that includes the header.